**Decision guide: which request retrieves a dream on your platform?**

The Get a Dream operation of the Claude Dreams API (research preview, so shapes may change without the usual deprecation period) fetches a dream, an asynchronous job that reorganizes a memory store. The URL and the authentication depend on where you call Claude.

**You use the Claude API directly.** Call `api.anthropic.com` with your API key as a bearer token:

```bash
curl https://api.anthropic.com/v1/dreams/$DREAM_ID \
    -H 'anthropic-version: 2026-10-21' \
    -H 'anthropic-beta: dreaming-2026-04-21' \
    -H "Authorization: Bearer $ANTHROPIC_API_KEY"
```

**You use Claude Platform on AWS.** The host contains your AWS region, curl signs the request with `--aws-sigv4`, and the workspace ID goes in a header:

```bash
curl https://aws-external-anthropic.$AWS_REGION.api.aws/v1/dreams/$DREAM_ID \
    -H 'anthropic-version: 2026-10-21' \
    -H 'anthropic-beta: dreaming-2026-04-21' \
    --aws-sigv4 "aws:amz:$AWS_REGION:aws-external-anthropic" \
    --user "$AWS_ACCESS_KEY_ID:$AWS_SECRET_ACCESS_KEY" \
    -H "x-amz-security-token: $AWS_SESSION_TOKEN" \
    -H "anthropic-workspace-id: $ANTHROPIC_AWS_WORKSPACE_ID"
```

**You use Google Cloud (Anthropic managed).** The project and workspace are part of the path, and `gcloud` supplies the bearer token:

```bash
curl https://claude.googleapis.com/v1/projects/$ANTHROPIC_GOOGLE_CLOUD_PROJECT/locations/global/workspaces/$ANTHROPIC_GOOGLE_CLOUD_WORKSPACE_ID/invoke/v1/dreams/$DREAM_ID \
    -H 'anthropic-version: 2026-10-21' \
    -H 'anthropic-beta: dreaming-2026-04-21' \
    -H "Authorization: Bearer $(gcloud auth application-default print-access-token)"
```

Some parts stay constant across the three requests. Each URL ends in `/v1/dreams/$DREAM_ID`, and each request sends `anthropic-version: 2026-10-21` together with `anthropic-beta: dreaming-2026-04-21`. Those two headers are optional on this endpoint, as is a third, `anthropic-workspace-id`. Of the three commands, only the AWS one sends that third header. The Google Cloud command identifies the workspace in its URL, under the location `global`.